**Rescue Medicine and Discontinuation in the NIH/FDA Protocol Template**

The clinical-trial-protocol skill in Anthropic's `anthropics/healthcare` GitHub repository ships with `FDA-Clinical-Protocol-Template.md`. It is a suggested format for Phase 2 and 3 trials funded by the National Institutes of Health (NIH) and run under an FDA Investigational New Drug (IND) or Investigational Device Exemption (IDE) application.

Section 6.5.1, "Rescue Medicine," sits under 6.5 Concomitant Therapy. Authors list every medication, treatment and/or procedure that may be provided during the study as "rescue therapy," along with relevant instructions for administering rescue medications. A trial to which this does not apply marks 6.5.1 as not-applicable.

The example wording leaves several blanks in angle brackets. One states whether the study site will or will not supply the rescue medication, another whether it is provided by the sponsor or obtained locally, and a third names the rescue medications that may be used. Two rules follow. Use of rescue medication should be delayed, if possible, for at least a stated timeframe after the study intervention is administered. The date and time of administration, the name and the dosage regimen must be recorded.

Section 7 comes next, titled "Study Intervention Discontinuation and Participant Discontinuation/Withdrawal." Nothing is written directly beneath that heading. The content belongs under subheadings such as 7.1 Discontinuation of Study Intervention and 7.2 Participant Discontinuation/Withdrawal from the Study. Its opening guidance names two ways of leaving a trial: a participant may withdraw voluntarily, or the principal investigator (PI) may discontinue the participant. The protocol should also state which adverse events would result in stopping the study intervention or in a participant's discontinuation or withdrawal.